What should thousands of evaluation requests have in common if they are meant to reuse a cached prompt on Claude? As much content as possible. Designing the requests around shared cached material improves the chance of a hit, and so does marking that material the same way in every request, not just in some. In the Message Batches API, where cache hits are best-effort, that means each Messages request in the batch includes identical `cache_control` blocks.